A key with the correct delete scope can still see 403 Forbidden when it removes a project or a file through the Claude Compliance API. This happens on projects in the new projects experience, where the refusal may come from the organization's own configuration and not from the key. An error code usually accompanies the response, though not always, and helps separate it from a missing-scope 403. The case is named "Delete refused by organization settings."